**Q: While debugging my MCP server I started writing incoming requests to a log file, tokens and all. A coworker winced when she saw it. Is that really such a big deal?**

She has good reason. The Model Context Protocol (MCP) authorization specification, version 2026-07-28, names this exact exposure under token theft: an attacker who obtains tokens cached or logged on the server, or tokens stored by the client, can access protected resources. The attacker's requests appear legitimate to resource servers, the servers that hold those protected resources. For that reason, both MCP clients and MCP servers MUST implement secure token storage and follow OAuth best practices as outlined in OAuth 2.1 Section 7.1. Your log file and any token cache on the server are places where tokens can be stolen, as is the client's token store.